**Seeing retries in the slow tail**

Retries can be part of the reason the slowest tasks of a Claude API app take so long. A developer who suspects this while hill-climbing an eval for latency has to log retry waits and failed attempts as separate measurements. They will not appear in the default timing, because the eval runner scaffold leaves both out of the `latency_s` field that it records.